Your interface has shown nothing from the agent for several minutes while its scripts run. One possible cause is that the agent's text shared a response with a script or a wait, and such text might not produce an `agent.message` event. To raise the chance of hearing where things stand, a Claude Managed Agents client using async tools (beta) asks directly, by sending a `user.message` that requests a report.